**Page first, instruction second: building a web page summary prompt**

To get a summary of a downloaded page from Claude Haiku (`claude-haiku-5-5`), the Claude Cookbook's Python recipe puts the page at the start of the prompt and the request at the end. The request reads "Please produce a concise summary of the web page content." Both parts travel together in one user message, `messages = [{"role": "user", "content": prompt}]`. An f-string joins them, with the variable `page_content` holding the page:

```python
prompt = f"<content>{page_content}</content>Please produce a concise summary of the web page content."
```

The markers that show where the page begins and ends are `<content>` tags.